A security analyst at a pharmaceutical company is reviewing old application-control rules and finds a ticket from a researcher: the program was approved to run from its install location, yet parts of it kept getting blocked.

The ticket concerned the Claude Science desktop app on Windows, which has since closed because Claude Science moved into Claude. Allow-listing it by path needs two locations, not one. The first is the program folder, `%LOCALAPPDATA%\Programs\ClaudeScience`. The second is the data folder; the default data folder is `%USERPROFILE%\.claude-science\`. The app unpacks components that it runs, such as the app window engine and the sandbox launcher, under the data folder. A rule covering only the program folder leaves those components outside the allow-list, which matches the symptom in the researcher's ticket.